**What "allow all edits" covers in VS Code**

*Q: When I pick "allow all edits" on a Claude Code permission prompt in VS Code, I'm only approving changes to files, not deletions. Correct?*

No, that answer also allows deletes. Claude Code 2.1.336, released on December 3, 2026, changed the "allow all edits" answer on VS Code permission prompts to say so directly. What the release changed was the wording of the answer, so that the inclusion of deletes is visible when you choose it. Read the option as covering both edits and deletes, and pick it only when you're willing to approve the two together. If your prompt doesn't mention deletes, your installed version may be older than 2.1.336.